**Q: What's Daffy MCP? I saw the name while browsing Claude plugins.**

Daffy MCP is a plugin listed in the Claude marketplace, under the tagline "Check your Daffy fund, donations and charities." It connects Claude to Daffy, a donor-advised fund, which is a single account that holds a person's charitable giving. After adding the plugin to Claude, a Daffy member can ask about their fund, their past donations and the charities they might support, all from within a conversation. The plugin needs a Daffy account (daffy.org) and is available to Daffy members in the US.